Side-by-side viewing of what different prompts produce came to Anthropic's Developer Console on July 9, 2024. Someone choosing between a brief prompt and a detailed prompt for Claude could look at both outputs next to each other. Anthropic named this view output comparison mode.